Sellers who want a ready-made way to grade their accounts and surface the risky ones in Claude Cowork do not have to start from nothing. Account-health skills built for that purpose, `/pipeline-review` among them, ship together in one package, which also helps with finding prospects, drafting outreach and personalized messages, shaping deal strategy, preparing for calls, and keeping the pipeline managed. That package is the Sales plugin.